**What's the back-out plan if the second project misbehaves? Docker Compose, Claude Enterprise MCP tunnel, no-gap method.**

Two actions cover it, whether the failure is in the new proxy's log, the new tunnel client's log or the tool-call test.

First, remove the new Compose project before you try again. `NEW` is the shell variable that holds its name:

```bash
docker compose -p "${NEW:?}" down
```

Second, undo or correct your edit immediately. Both projects run from the same deployment directory, and the first project reads the same files when it restarts, so a bad edit left in `config/` would reach it too.

The passing results are `mcp-proxy listening`; `relay authenticated` with no `at capacity` line; and `request completed` with status `200` or `202` with no failed call.